**"blocked by org policy" in Claude Code channels**

"blocked by org policy" is the message Claude Code shows when an organization hasn't enabled channels and you try to load one. A channel is an MCP server that pushes webhooks, alerts or chat messages into a session. The remedy is for the organization admin to enable channels first. Channels are in research preview, and Team and Enterprise organizations must explicitly turn them on. The `--dangerously-load-development-channels` flag doesn't get around this, since it skips only the allowlist.